A company that sells library-catalog software has a refactoring agent on Claude Fable 5.1 at its default effort. Asked to cut the bill sharply, the maintainer expects to lose quality whichever way she goes.

One test worth running pairs the newer model with a low effort level, effort being the setting that trades cost for intelligence. On 463 problems of Anthropic's SWE-bench Pro subset (those whose reference solutions also pass with no network access), Claude Fable 5.2 at `low` solved 94.6% for $0.39 USD per solved task. Fable 5.1 at its default solved 92.4% for $1.17 USD. The newer model solved more for about a third of the cost. Fable 5.2 has data retention requirements, which she should check first, and the result needs confirming on her own refactoring jobs in cost per completed task.